Running tools in a loop, recovering from refusals and using an MCP (Model Context Protocol) server are all possible from Rust with the Claude API, but the beta `anthropic` SDK has no dedicated helper for them. For tools, you code the manual tool-use loop, since the tool runner is missing. For refusals, server-side `fallbacks` does the work, or your own retry on the fallback model where the platform doesn't offer `fallbacks`; this covers for the absent refusal fallback middleware. For MCP, the MCP connector or your own declarations of the server's tools stand in for MCP helpers.